**Picking tool requests out of a Claude API response**

Text and tool requests can share the same list of content blocks in a reply from the Claude API, and only the tool requests need executing. A Python application separates them out first, then iterates over them, running every tool and accumulating one result block per request in a list. The test that performs the separation is `block.type == "tool_use"`, applied to each block of `message.content`.

```python
tool_requests = [block for block in message.content if block.type == "tool_use"]
```